# Product Profile: Claude for Excel

Claude for Excel is one of the four add-ins in Anthropic's Claude for Microsoft 365, alongside those for PowerPoint, Word and Outlook.

**Link to other files.** Claude works across open files, so a spreadsheet can drive the documents built on it. If a user adjusts an assumption in Excel, the chart in PowerPoint and the number in the Word memo update automatically. Anthropic's guidance is to keep the spreadsheet, deck and memo open side by side so that changes flow between them.

**A second route.** Microsoft 365 Copilot customers can also work with Claude AI models directly within Excel, and within PowerPoint.

**Reported uses.** Several customers quoted in Anthropic's announcement spoke about Excel, and these claims are theirs.
- A quote about ServiceNow said the company was rapidly adopting Claude for M365 (Microsoft 365). It said Claude performs the work in Excel itself instead of asking people to move content between tools, "driving step change in productivity."
- One customer said analysts build and update coverage models with the add-in and use it to pressure-test their work, "all with a step-change in efficiency."
- Another said: "Claude in Excel allows my teams to build an initial version of complex models faster, enabling them to focus on refining the model, pressure testing inputs and assumptions, and exploring more scenarios and trade-offs."